The job log of a subtitle translation service stores the first event of each streamed Claude reply as the record of the job. Every row shows an empty body and no reason for finishing.

That first event, `message_start`, is sent at the opening of a Messages API stream and holds only the outline. Its `message` has an `id`, `"role": "assistant"`, the `model` (for example `claude-opus-5-6`) and `"content": []`, while `stop_reason` and `stop_sequence` are both null. The text arrives afterward in content block events, and the stop reason comes near the end:

```sse
event: message_delta
data: {"type": "message_delta", "delta": {"stop_reason": "end_turn", "stop_sequence":null}, "usage": {"output_tokens": 15}}
```

The log can take the `id` and `model` from `message_start` and fill in the stop reason from `message_delta`. Token counts in the `usage` of `message_delta` are cumulative.